Marcus manages an engineering group whose releases go out cleanly and then trail loose ends. The support team hears about new features from customers, the changelog is weeks behind, and finished tickets sit open on the board. He wants the wrap-up work written down as part of the release.

The checklist produced by the `/deploy-checklist` skill, in the Engineering plugin of Anthropic's knowledge-work-plugins repository, has a section for the period after the code is live:

```markdown
### Post-Deploy
- [ ] Confirm metrics are nominal
- [ ] Update release notes / changelog
- [ ] Notify stakeholders
- [ ] Close related tickets
```

The first item is technical: confirming that metrics look normal. The remaining three cover the gaps Marcus sees, namely release notes or the changelog, stakeholder notification and ticket closure. He asks each deployer to tick all four before calling a release finished.